A wedding-planning tool's Claude Managed Agents assistant rewrote a couple's vendor shortlist, and they preferred the earlier one. The developer has already found the `memver_...` ID of the earlier state and now needs the exact text it held.

In a Managed Agents memory store (public beta), each change to a stored text file, called a memory, is saved as an immutable memory version. One version can be fetched by ID. The Python SDK call takes the version ID first and the store ID as a keyword, and the text is in `content`:

```python
version = client.beta.memory_stores.memory_versions.retrieve(
    version_id, memory_store_id=store.id
)
print(version.content)
```

To bring the shortlist back, the developer can pass that text to an ordinary update of the memory:

```python
client.beta.memory_stores.memories.update(
    mem.id, memory_store_id=store.id, content=version.content
)
```